Hamid, an observability lead at a shipping company, switched off a monitoring feed for the company's Claude organization while his team rebuilt the server behind it. He wants to try the rebuilt server, but he worries that a trial would turn the feed back on or leave a failure on its record.

The beta Claude API lets him test it as it stands. The feed is a telemetry destination, an OpenTelemetry destination registered for the organization, and the test call is:

```
POST /v1/organizations/telemetry_destinations/{destination_id}/test
```

A disabled destination can be tested too, so Hamid does not need to enable it first. The test sends one span named `anthropic.test` and reports the destination's answer, while the destination's configuration, `state` and `delivery_health` do not change. Whether the test succeeds or fails, his destination stays disabled and its `delivery_health` reads as it did before.